"CSV has a numeric `price` column" is the sort of explicit, independently gradeable criterion that a Claude Managed Agents (beta) outcome needs, since a separate grader scores the agent's artifact on each criterion. Such criteria are written in Markdown and supplied in the required `rubric` field of `user.define_outcome`. Omitting that field from an outcome event in `initial_events`, the seeding array of a session create call, fails the entire create with status 400.